`WKUserScript` registration order is the first thing to check when message handlers fail to trigger in a Zoom Virtual Agent iOS integration. That advice comes from the iOS troubleshooting guide in the virtual-agent skill of the partner-built Zoom plugin, which lives in Anthropic's knowledge-work-plugins repository. The guide asks the developer to ensure that both the `WKUserScript` and the handlers are registered before the page loads. Its second check concerns naming: each handler name has to match exactly the reference used for it in the injected JavaScript.